**`eventHandler.destroy()` on `connection-change` (Zoom Video SDK for Web example)**

`eventHandler.destroy()` is the cleanup call in the Zoom plugin's example for the Zoom Video SDK for Web. Here `eventHandler` is an instance of the example class `ZoomEventHandler`, and `destroy()` removes the listeners it registered. The call is triggered on leaving a session: the example listens for `connection-change` and runs it when `payload.state === 'Closed'`.

```javascript
const eventHandler = new ZoomEventHandler(client, stream);
eventHandler.init();

// Cleanup on leave
client.on('connection-change', (payload) => {
  if (payload.state === 'Closed') {
    eventHandler.destroy();
  }
});
```